**My MCP tool returns an embedded text resource rather than plain text. What should a TypeScript client send Claude for that?**

Send the resource's text as an ordinary text block. The TypeScript client in the Model Context Protocol (MCP) "Build an MCP client" tutorial (TypeScript MCP SDK 2.0.0 or higher) converts tool results into Messages API blocks, and two MCP block types pass their text on. A `text` block keeps its text, and a `resource` block that has text contributes `block.resource.text`. These are the two branches, taken from the loop over `result.content`:

```typescript
if (block.type === "text") {
  content.push({ type: "text", text: block.text });
} else if (block.type === "resource" && "text" in block.resource) {
  content.push({ type: "text", text: block.resource.text });
}
```

The check `"text" in block.resource` matters. A resource without text does not match it and becomes a text placeholder that names the unsupported type.